**Someone told me Claude Desktop has a browser inside it. We're on a third-party deployment. How do I allow it?**

Set `builtinBrowserEnabled` to `true`. It is a boolean for Claude Desktop on third-party (3P) deployments, false by default and available since version 2.2553.0; in the Admin Console it is set automatically. The key allows a browser in the app where users and Claude can open and work with web pages. Site sign-ins stay on the device until cleared.

The app checks the addresses of public sites that open or are framed in this browser against Anthropic's site safety list on `releases.claude.com`, with the query removed. Allow that host through your firewall, because a failed check leaves Claude's page tools off for the site.